Forecasting is offered as an example of an advanced feature that goes beyond standard analytics in one Claude marketplace listing on claude.com. That listing invites users to draw on BigQuery's advanced features so as to produce what it calls higher-value intelligence. The entry making this statement is the one for the Google Cloud BigQuery connector.